**Code review: collecting Claude Haiku 5.5 sub-agent reports in Python**

The code under review follows the Claude Cookbook recipe "Using Haiku as a sub-agent" and uses the Anthropic Python SDK. Each Apple earnings PDF goes to its own `claude-haiku-5-5` call, called a sub-agent, as PNG page images followed by the prompt text. In the excerpt, `messages` holds those images and the prompt, and `process_pdf` runs the extraction for one file.

```python
MODEL_NAME = "claude-haiku-5-5"

# inside extract_info(pdf_path, haiku_prompt)
response = client.messages.create(model=MODEL_NAME, max_tokens=2048, messages=messages)
return "".join(block.text for block in response.content if block.type == "text"), pdf_path

# top level
with ThreadPoolExecutor() as executor:
    extracted_info_list = list(executor.map(process_pdf, pdf_paths))

extracted_info = ""
for info in extracted_info_list:
    extracted_info += (
        '<info quarter="' + info[1].split("/")[-1].split("_")[1] + '">' + info[0] + "</info>\n"
    )
```

**Keep the quarter tags.** Every report is wrapped in an XML element carrying its quarter, so the combined string reads `<info quarter="Q4">…</info>`, then `<info quarter="Q3">…</info>`. The Markdown reports reuse the same numbered headings, which run from Document Identification through the net sales sections (total, category, reportable segment) to Key Contributors to Changes in Net Sales and Supplementary Context. The tag shows which quarter's PDF a block came from.

**Note the file name dependency.** The label is the second underscore-separated piece of the name, so `FY23_Q4_Consolidated_Financial_Statements.pdf` yields `Q4`.

**Question the output cap.** With `max_tokens=2048`, the sample Q4 report from Claude Haiku 5.5 broke off mid-sentence at the opening of its section 6 Gross Margin Analysis. It delivered neither the gross margin numbers nor the requested closing summary. The loop appends `</info>` regardless, so a closed tag is no evidence that the report inside it is finished.